**What's the difference between an objective and a key result, according to Anthropic's metrics-review skill?**

The metrics-review skill, part of the product-management plugin in Anthropic's GitHub repository anthropics/knowledge-work-plugins, separates the two halves of an OKR (Objectives and Key Results) by whether they are measured. An Objective is a qualitative, aspirational goal describing what you want to achieve. It should be inspiring and memorable, bound to a quarter or a year, and directional instead of tied to a particular metric. Key Results are the quantitative part: measures that show whether the objective was achieved. Each one is specific and measurable, time-bound, and has a clear target. The skill also asks that Key Results be based on outcomes, not outputs.